**Outbound traffic has to go via a proxy. Python setup?**

*Short answer preferred. Also, I already have a custom transport; can I stack the two?*

With the Anthropic Python SDK, set the proxy on a `DefaultHttpxClient` and pass that as `http_client`:

```python
from anthropic import Anthropic, DefaultHttpxClient

client = Anthropic(
    http_client=DefaultHttpxClient(proxy="http://my.test.proxy.example.com")
)
```

`DefaultHttpxClient` is the recommended class for this because, unlike a raw `httpx2.Client`, it keeps the SDK's defaults, including timeouts and connection limits.

Stacking doesn't work. If `DefaultHttpxClient` gets both `proxy` and `transport`, requests go through the proxy and your transport isn't used. Pass `transport` without `proxy` when you want requests to travel over the transport.